A bootcamp student has just cloned the anthropics/claude-agent-sdk-demos repository and wants to try the example that writes a resume for someone. She is staring at her terminal, unsure how to tell the program whose resume to make.

For the Resume Generator demo, built on the Claude Agent SDK, the name goes on the command line as an argument. Two commands are needed in the `resume-generator` directory. The first installs the dependencies, and the second starts the demo with the person's name in quotes:

```bash
npm install
npm start "Person Name"
```

She swaps `Person Name` for the person she wants researched. The demo then searches the web for that person's professional background and saves a 1-page Word resume to `agent/custom_scripts/resume.docx`.